A language tutoring app keeps notes about each learner that carry across lessons. Its developer runs the agent's tools on her own machines and has been searching the disk to work out where those notes are stored during a lesson.

No searching is needed. In a self-hosted sandbox for Claude Managed Agents (beta), every memory store attached to a session gets a local copy under `/mnt/memory/<store>/`, with a separate directory for each store. An example path is `/mnt/memory/user-preferences/`.

The API also reports the location. The session's memory store resource has a field holding the directory's full path, so her code can read it there. The field's spelling depends on the SDK language:

* `mount_path` is the API's name.
* Java and PHP use `mountPath`.
* C# and Go use `MountPath`.